A product-tagging service for an online shop wants Claude to answer with no reasoning step, but some models return a 400 error when asked to skip it. The developer has been finding out which ones by trial and error.

The Claude Models API answers this ahead of time. Each model's `capabilities` object contains `thinking.types.disabled`, which says whether the model accepts the setting that turns thinking off:

```
thinking: {type: "disabled"}
```

When `supported` is `false`, the model rejects that setting with a 400 error. A model that doesn't support thinking at all reports `true`, so `true` doesn't imply the model can think.

The service should still handle errors. The API can refuse a `"disabled"` request for other reasons even when `supported` is `true`, such as an effort level the model doesn't allow while thinking is off.